Picture a laptop that holds credentials for a staging AWS account and a production one. Whichever set the Anthropic Terraform provider picks up, from the default AWS credential provider chain or from the profile given in `aws_profile`, is what signs its requests. On Claude Managed Agents on Amazon Bedrock (`platform = "bedrock"`) and Claude Platform on AWS (`platform = "aws"`) alike, the provider refuses to continue when those credentials come from an account other than the one you declared in `aws_account_id`.

```hcl
provider "anthropic" {
  platform       = "bedrock"
  aws_region     = "us-east-1"
  aws_account_id = "123456789012"
  aws_profile    = "staging"
}
```